**Q: Resume event on a Zoom Video SDK share: resubscribe only when needed, not every time?**

Right, that is how the `ScreenShareManager` example for Windows handles it, in the partner-built Zoom plugin in Anthropic's knowledge-work-plugins repository. On `ZoomVideoSDKShareStatus_Resume` it re-subscribes only if two conditions hold: the share is already tracked, and its `isSubscribed` flag is false.

```cpp
auto* sub = FindSubscription(action);
if (sub && !sub->isSubscribed) {
    IZoomVideoSDKCanvas* canvas = action->getShareCanvas();
    if (canvas) {
        canvas->subscribeWithView(mainShareWindow_, 
            ZoomVideoSDKVideoAspect_Original);
        sub->isSubscribed = true;
    }
}
```

`FindSubscription` looks up the tracked entry by its share action pointer. The re-subscription always passes `ZoomVideoSDKVideoAspect_Original`. An untracked share, or one still marked as subscribed, triggers no call at all.